A surf forecast service has Claude call `post_swell_report` every hour and `archive_season` a few times a year, both with schema-enforced arguments. Its developer assumes that each tool's definition leaves the API's cache one day after it was first sent.

The clock starts elsewhere. With strict tool use (`strict: true` on a tool in the Messages API), Claude Platform compiles the tool's `input_schema` into a grammar, using the same pipeline as structured outputs, and caches the tool schema temporarily. The window lasts up to 24 hours and is measured from the schema's last use.

For the hourly tool, each request moves the last use forward, so its schema can remain cached while the service keeps running. For `archive_season`, a final use at 9:00 on Monday gives a window that ends by 9:00 on Tuesday.